# Lookup cards: which API answers this question?

Each card starts from something a developer wants to retrieve and names the Claude Platform API that returns it.

**"Does this model accept `thinking: {type: "between_tools"}`?"**
Ask the Models API. On October 15, 2026, it added `capabilities.thinking.types.between_tools` to `GET /v1/models` and `GET /v1/models/{model_id}`. The setting in question turns off up-front thinking. For one model, the call looks like this:

```http
GET /v1/models/claude-haiku-5-5
```

**"What standing instructions have our members saved?"**
Ask the Compliance API at `GET /v1/compliance/organizations/{org_uuid}/user_preferences`. Released in beta for Claude Enterprise organizations on October 15, 2026, it returns the text saved as **Global instructions** in Cowork and as **Instructions for Claude** in claude.ai. It takes the organization's existing Compliance Access Key with the `read:compliance_user_data` scope. From January 5, 2027, it withheld the instructions of some members who were part of a domain claim or started moving personal account data into an organization, and those members appear to have none.

**"Where are chats from the unified Claude experience?"**
They come back from the Compliance API chat endpoints, which started including them on October 8, 2026. That addition was a beta for Claude Enterprise organizations and works with the Compliance Access Key already in use.

**"Can we get a Claude Docs document as a file?"**
The Compliance API can download it as a Word file. This capability arrived in beta on October 8, 2026.